**No history from before you subscribed**

Kofi, a data analyst, connects an agent to his team's chat server on Friday and expects it to receive the messages posted since Monday. Nothing older than his subscription shows up, and he suspects a bug.

This is how the MCP (Model Context Protocol) Events Extension is designed. SEP-3415 (created 2026-10-05, status Final) has no mechanism to replay events from before subscription time. A cursor, the opaque server-defined marker that lets a client resume after a disconnect, represents "now" and forward.

Even resuming has limits: replay is optional per event type, and `truncated: true` signals that events were skipped. Guaranteed delivery is also out of scope for this revision. Kofi should treat the subscription as covering Friday onward, and he should not build his report on the assumption that every event arrives.